# Worked Example: A Pull Request Review in Claude for Legal

This hypothetical case applies the Code of Conduct of Anthropic's GitHub repository `anthropics/claude-for-legal`, a document adapted from version 2.1 of the Contributor Covenant.

**The situation.** A contributor opens a pull request, and a reviewer disagrees with the approach and explains why.

**What the code expects of both people.** All five expected behaviors are relevant. The reviewer should write in welcoming and inclusive language and show empathy toward the contributor as a fellow community member. The contributor should take the constructive criticism gracefully. Each should respect the other's differing viewpoint and experience, and each should keep the focus on what is best for the community and the project.

**The thread goes wrong.** A third participant joins and posts insults aimed at the contributor.

**Who can report it, and how.** The contributor experienced the behavior and the reviewer witnessed it, so either may report. Contacting a project maintainer directly through GitHub is one route. Opening an issue is the other, meant for reports that do not need to be private. According to the code, every report will be reviewed promptly and handled as confidentially as the reporting channel allows.

**What can follow.** The project maintainers determine the outcome for someone who violates the code. The third participant may be warned, temporarily banned, or permanently removed from project participation.

**A variation.** Suppose the person posting the insults is a maintainer, or a maintainer does not enforce the code. Maintainers who do not follow or enforce the Code of Conduct may face the same consequences as any other participant.